# One variable name, two different keys

Self-hosted Claude Managed Agents on the Docker Compose development stack involves two secrets that are easy to confuse, and both sit in the `.env` file of the `compose` directory. The Claude API key is what the server uses for model calls. The server API key, stored as `CMA_SERVER__API_KEY`, is what your applications send to the server.

The `ant` CLI is such an application. It must find the server API key, not the Claude API key, in `ANTHROPIC_API_KEY`:

```bash
export ANTHROPIC_BASE_URL=http://127.0.0.1:8400
export ANTHROPIC_API_KEY=$(grep '^CMA_SERVER__API_KEY=' .env | cut -d= -f2)
```

These values are right for the client and wrong for the server. If `docker compose up` runs in a shell where they are exported, Compose passes them along, and the server sends its calls to itself instead of the Claude API. The remedy is separation: the first terminal runs every `docker compose` command, and a second terminal, opened in the same directory, holds the two exports and runs `ant`.

Once the second terminal is set up, `ant` queries your server. A session needs two identifiers, one for the agent and one for the environment, and both can be looked up by name:

```bash
AGENT_ID=$(ant beta:agents list --format raw \
  --transform 'data.#(name=="Quickstart agent").id' --raw-output)
ENVIRONMENT_ID=$(ant beta:environments list --format raw \
  --transform 'data.#(name=="compose-sandbox").id' --raw-output)
```

`Quickstart agent` is the name of an agent that you created earlier with `ant apply`. You do not choose `compose-sandbox`, because the stack gives its environment that name.